A hobbyist who maintains a small MCP server for train timetables has put a verification file on his own domain. He opens a terminal, runs `curl` against it, sees the right text come back, and still cannot log in to publish. He is sure the file is fine.

He is using HTTP authentication for the official MCP Registry (currently in preview), which proves domain ownership through a file at `/.well-known/mcp-registry-auth`. When he runs `mcp-publisher login http`, the Registry fetches that file from its own infrastructure. His laptop is not the machine making the check. A `curl` that succeeds locally shows only that his own machine can reach the file, and it does not prove that login will work. The condition he has to meet is that the Registry itself can reach the endpoint, so he should look at what stands between the Registry and his server.